# The system-design skill in Anthropic's Engineering plugin

Anthropic's GitHub repository `anthropics/knowledge-work-plugins` contains a software engineering plugin called the Engineering plugin. It is designed primarily for Cowork, Anthropic's agentic desktop application, and it also works in Claude Code. One of its skills, a file of written instructions for Claude, is `system-design`, stored at `engineering/skills/system-design/SKILL.md`. The skill helps design systems, services and architectures and evaluate architectural decisions.

A framework of five numbered steps organizes the work:

1. Requirements Gathering
2. High-Level Design
3. Deep Dive
4. Scale and Reliability
5. Trade-off Analysis

The first and last steps frame the three in the middle. Requirements Gathering sorts what must be known about a system into three groups. Functional requirements describe what the system does. Non-functional requirements concern scale, latency, availability and cost. Constraints are the limits that the builders work within, and the skill names three of them: team size, timeline and the existing tech stack.

Trade-off Analysis closes the framework with a short rule: "Every decision has trade-offs. Make them explicit." Five considerations accompany the rule, namely complexity, cost, team familiarity, time to market and maintainability.

Several concerns turn up at both ends. Cost is listed as a non-functional requirement in step 1 and again as a consideration in step 5. The team appears first as team size, a constraint, and later as team familiarity. Time enters as the timeline at the start and returns as time to market when trade-offs are weighed.